**To save setup, my server shares one config object across users' Claude threads and tweaks it per request. The SDK copies it anyway, right?**

It does not. Objects that you pass to a message thread (beta) in the Anthropic TypeScript SDK, created with `client.beta.messages.thread(...)`, aren't copied. An edit to one of them can reach later requests, and that includes automatic resumes, which continue a turn that stopped early. A tweak made for one user could therefore show up in a request made for another user whose thread holds the same object.

Give each user their own thread and their own objects, built fresh for that user.